**Shortest Python snippet that dumps every Claude model Amazon Bedrock offers? Boto3 only, please.**

Create a Boto3 client for the `bedrock` service, filter by provider, and loop over the summaries:

```python
import boto3

bedrock = boto3.client(service_name="bedrock")
response = bedrock.list_foundation_models(byProvider="anthropic")

for summary in response["modelSummaries"]:
    print(summary["modelId"])
```

Each printed `modelId` is a base model ID, such as `anthropic.claude-opus-5-5`. A base ID has no routing prefix, and in most AWS regions a request that passes it alone fails with an HTTP 400 error. To call the model, use its inference profile ID, which adds a prefix and a period in front, for example `global.anthropic.claude-opus-5-5` for Claude Opus 5.5.